**Q: New to this. My benchmark script changes effort between turns of a Claude conversation, and the cost figures jump around. What am I doing wrong?**

The script is probably measuring cache invalidation along with effort. On the Messages API, the top-level effort setting shapes the rendered prompt, and changing it mid-conversation can invalidate all or part of the prompt cache. The re-billed prefix then lands in the cost of the effort level you're testing, as noise that looks like an effect of effort.

Keep effort fixed within any session whose cost you're measuring, and give each effort level its own session. A per-message form of effort keeps the cache, but only on the models and `thinking` settings that accept it.